A QA lead has defined a custom reviewing agent for her team and wants certain tools to be off limits to it by name. She would also like the check that runs at stopping time to be written as a prompt.

Claude Code 2.0.30 added one feature for each wish. Custom agent definitions in Anthropic's coding tool gained a field for explicit tool blocking:

```
disallowedTools
```

She uses that field in the reviewing agent's definition to block the tools it should not have.

The release also added prompt-based stop hooks, which are stop hooks driven by a prompt. They were extended in Claude Code 2.0.41 with a `model` parameter, allowing users to specify a custom model for hook evaluation.